Marisol builds software for a tutoring company whose lessons run on Zoom. The scheduling staff want one screen that shows what each lesson is and also tells them, as it happens, when it begins, who has arrived and when it wraps up.

The partner-built Zoom plugin for Claude, in the anthropics/knowledge-work-plugins GitHub repository, has a use-case guide for this need. It is titled "Meeting Details with Event Subscription" and lives at `skills/general/use-cases/meeting-details-with-events.md` inside the plugin. The guide describes a common integration pattern with two halves. The app first gets meeting information through the Zoom REST API. It then receives real-time updates through webhooks, which are notifications Zoom sends to the app's endpoint when a meeting starts, when it ends, or when participants join or leave. The REST call gives Marisol the lesson's description, and the webhooks keep her screen current.